A shell helper that adds identical `-H` lines to all of its Claude API calls runs into trouble once its key is scoped to the whole organization. Message requests made with that key need a `wrkspc_...` workspace ID in their headers, so the ID seems to belong in the shared list. Admin API requests, however, refuse it. The helper needs two header lists, one for Admin API calls and one for the rest, and only the second contains `anthropic-workspace-id`.